**`reach` compared with `components`**

`reach`, in the Claude Enterprise Plugins API, takes into account everything a plugin version declares. The `components` list is narrower: it leaves out monitors, LSP servers, workflows, and app settings, all of which `reach` does count. As a result, `reach` can read `privileged` on a version whose `components` list has no entries. It can also read `remote` on such a version when something else the version declares qualifies it.